The most decision-relevant claims come first when Claude lists the checkable claims from a Clinical Trial Forecast report, and the list stops at an upper limit. Whatever number the claims step's brief supplies becomes that limit. The skill's claim-extraction prompt, kept in Anthropic's anthropics/life-sciences GitHub repository, refers to the number by the placeholder MAX_CLAIMS.